Advancing safety while preserving customer privacy and control is the kind of architecture enterprises need, in the view of Meir Amiel, Salesforce's President and Chief Trust and Infrastructure Officer. He also cautioned that "There's still more work to do to meet the full trust expectations of some organizations." The design he credited with meaningful progress toward that goal, in his December 18, 2026 interview with Anthropic, was the machine-only, ephemeral automated review in Claude's Enterprise Frontier Safeguards.